`.claude-plugin/plugin.json` is the file that holds plugin metadata in the standard Claude Code plugin structure. It sits in a `.claude-plugin/` directory inside the plugin's folder. The plugin's documentation is kept separately, in a `README.md` at the plugin root. The relevant part of the layout shown in the `anthropics/claude-code` plugins README is:

```
plugin-name/
├── .claude-plugin/
│   └── plugin.json          # Plugin metadata
└── README.md                # Plugin documentation
```